# After-Action Review: A Sandbox AWS Account Was Linked to Anthropic by Mistake

**Background.** Our organization is approved for the Cyber Verification Program, one of Anthropic's programs that give approved organizations more access. Anthropic cannot tell that an AWS account calling Claude is ours, so we link the accounts where the program should apply. A linked cloud account is one we have proved we administer.

**What happened.** The security team began using Claude in a second AWS account that needed the same program, so linking it was correct. An engineer entered the ID of a general sandbox account instead, and the sandbox's admin ran the setup.

**Why the link succeeded.** Only someone who administers an account can run the setup, so a completed link shows Anthropic that the account is ours. The sandbox is ours. Whether it ought to carry our programs was our decision to make.

**Why it mattered.** Programs that an organization is already approved for can apply once an account is linked, so accounts that shouldn't have them should stay unlinked.

**What we could fix ourselves.** Granting verification access gave Anthropic read access, which differs by cloud and which we can remove later. The link was another matter: only Anthropic can unlink an account or move it to another organization, and an account belongs to one organization's links at a time.

**Actions.**
1. Ask Anthropic to unlink the sandbox.
2. Link the security team's second account.
3. Confirm that the platform used there offers the Cyber Verification Program. A link is not an approval, and it cannot make a program work on a platform that lacks it.